At a smart-home company, the security engineer and the reliability engineer both ask the same thing of the thermostat-support agent: what did it call, and when? The developer currently exports logs for each of them separately.

Claude Platform's OpenTelemetry tracing can deliver that record to a partner platform that covers security as well as observability. Datadog provides AI-powered observability and security, and Splunk is for observing, evaluating and securing agents. Each trace documents one request, and each span within it is a step such as a tool use.

The agent uses MCP connector tools, which the API runs, so it needs API tracing. An Admin adds a destination in the Claude Console or through the Admin API. This is supported on the Claude API, Claude Platform on AWS and Claude Models on Google Cloud (Anthropic managed).